Pull requests at a small software shop get unit tests written automatically through the Claude API. After a one-line change from Claude Sonnet 5.5 to `claude-sonnet-5-6`, everything ran cleanly, but a reviewer felt the tests had changed character and asked what else was different.

The effort level had changed. The requests never set it, so they took each model's default: `high` on Claude Sonnet 5.5 and `medium` on Claude Sonnet 5.6. No error or failed call flags the drop. Staying at `high` on Claude Sonnet 5.6 requires setting it explicitly.

Matching the label doesn't reproduce the old behavior exactly, though, because a given level doesn't mean the same amount of thinking on each model. The shop should run a sample of its own pull requests at several levels on Claude Sonnet 5.6 and choose from those results.